# Worked example: enrollment links on Claude Platform on AWS

A team running on Claude Platform on AWS adds a "Link your Anthropic organization" button for its end customers. Each click creates an enrollment link, a URL that takes the customer to Anthropic's Verification Portal to connect their user profile (the ID sent with their requests) to their organization.

Claude Platform on AWS uses the `enrollment_url` endpoint in place of `action_urls`, and it needs a beta header. For profile `uprof_011CZkZCu8hGbp5mYRQgUmz9`, the method, path and beta header are:

```http
POST /v1/user_profiles/uprof_011CZkZCu8hGbp5mYRQgUmz9/enrollment_url
anthropic-beta: user-profiles-2026-08-18
```

No request body is sent. The response contains `url` and `expires_at`, the same two fields that `action_urls` returns.

The team's backend is written in Go, where the call is `client.Beta.UserProfiles.NewEnrollmentURL()`. Other languages also keep it in the beta namespace: TypeScript has `client.beta.userProfiles.createEnrollmentURL()` and Python has `client.beta.user_profiles.create_enrollment_url()`. To try it from a terminal, the CLI command is `ant beta:user-profiles create-enrollment-url`.

During a test, a customer admin clicks the button twice. The backend makes two calls and gets two links, because every call returns a fresh one. The second does not cancel the first, so either works until its own `expires_at`.

The admin opens the first link and is asked to log in despite having claude.ai open in another tab. This is expected, as the portal's session is independent of claude.ai and the Claude Console. An existing Anthropic account for either product works, and a person with none creates one at login. The admin closes the tab by accident, reopens the same link (allowed until it expires), logs in, and chooses which of their organizations to link.